On help-desk duty for a hackathon, Yusuf receives three screenshots in ten minutes, each showing a different error from the same starter chatbot. All three teams use the Kotlin tutorial client for the Model Context Protocol (MCP), which links Claude to a tool server.

The first screenshot says `Connection closed`. That team should check the server path passed to the client and then run the server command directly to see whether it starts.

The second says `Tool execution failed`. Yusuf tells this group to verify that the environment variables required by the tool are set.

The third says `ANTHROPIC_API_KEY is not set`. These participants need to check their environment variables, because the client reads the key from the environment at launch:

```kotlin
val apiKey = System.getenv("ANTHROPIC_API_KEY")
```